`param.Override[T](any)` takes a type parameter and a value. In the Anthropic Go SDK, `T` names the request struct that would normally be sent, and the argument is the custom value that goes out in its place. The example uses `anthropic.FooParams` as an illustrative type: the Claude API receives the number `12` where an object would otherwise appear.

```go
// Send a number instead of an object
custom := param.Override[anthropic.FooParams](12)
```